A coding agent on the Claude API solves nearly every bug-fix test in a game studio's suite. Then an engineer notices that the folder of expected patches sits inside the repository the agent is allowed to read.

This is label leakage: the expected answer, or a near-paraphrase of it, appears somewhere the model can see. A readable file is only one route. An eval audit checks five places:

- the prompt
- few-shot examples (worked samples placed before the task)
- the system message
- a tool description
- a file the agent can read

Leakage is common in few-shot setups assembled by copy-pasting from the golden set, the collection of reference answers. The engineer moves the expected patches out of the agent's reach, then inspects the other four places for the answers and for reworded versions of them, since an exact-match search would miss a near-paraphrase.